**Decision guide: where to turn after a wrong answer from Claude**

Claude, Anthropic's AI assistant, is a frontier Generative AI model. Models of this kind have some limitations at present, and hallucination, meaning incorrect or misleading output, is a byproduct of them. After you notice such an answer, three routes are available, and the right one depends on what you want to accomplish.

| Your goal | Route |
|---|---|
| Flag one particular response as unhelpful | The thumbs down button |
| Send thoughts or suggestions in your own words | Email feedback@anthropic.com |
| Learn how the technology works | https://www.anthropic.com/research |

**Choose the thumbs down button** when your complaint concerns a specific reply. Suppose Claude gave a misleading explanation in the middle of an otherwise useful conversation. A thumbs down on that reply lets Anthropic know which response fell short.

**Choose email** when you have something to say. A person who has formed an opinion about Claude's answers, or who has an idea for improvement, can send it to Anthropic at feedback@anthropic.com.

**Choose the research page** when your aim is understanding. At https://www.anthropic.com/research, Anthropic describes how its technology works and shares its research on developing safer, steerable, and more reliable models.

The routes can be combined: you might mark a reply with a thumbs down and also email a suggestion that it prompted.